**Troubleshooting: three problems scientists meet when using Claude**

These entries follow the Claude Academy course AI Fluency for Scientists (beta), in which learners build three things: a research workspace, a weekly literature agent that finds new papers in their field, and a personal benchmark.

**Symptom: the answers are generic, and you keep re-explaining your project.**
*Cause:* AIs tend to give generic answers unless they have context about your work.
*Fix:* Work out what the AI needs to know and make that context persist between sessions. The course teaches both, and you build a workspace where Claude already knows your research.

**Symptom: a new model has been released, and you cannot tell whether it matters for you.**
*Cause:* New models appear often, and their public scores say little about your own work.
*Fix:* Keep a repeatable benchmark made of tasks you care about. The one built in the course has five tasks and shows within minutes whether the new model is better at your work. Decide ahead of time what you will do when a model does improve.

**Symptom: Claude summarized a journal's AI policy, and you are unsure whether you can rely on the summary.**
*Cause:* Claude's answers show you where to look in the policy. They do not replace the policy.
*Fix:* Open the journal's policy and find each passage that Claude quoted. If you checked the same policy for an earlier paper, read it again anyway. These rules change often, so the course advises rereading the policy for every submission.